The description of freee-api-skill, the skill in the freee plugin for Claude, names specific freee tasks in addition to product areas. Among them are expense reimbursement, transaction registration, attendance time-clocking, pay slips and quotations. It also mentions trial balances, journal entries, employee management, man-hour registration and sales management. These appear on the plugin's listing in the Claude plugin marketplace on claude.com.